**Data retention and data sharing: required state in linked projects**

Data retention and data sharing are two Google settings that must be off for Claude models when a platform uses Enterprise Frontier Safeguards (EFS, beta) on Google Cloud. The rule covers every project the platform linked. If they aren't off, Anthropic can retain that project's requests outside the platform's bucket. New projects need no action, since both settings start off. Organizations in the Cyber Verification Program should ask their Anthropic account team before changing either one.